When a chatbot client and a Team Chat client run together in one Zoom Rivet app, they should not share a port number, and both numbers should be written out in the app's documentation and deployment configs. A config might, for example, set `RIVET_CHATBOT_PORT` to 4001 and `RIVET_TEAMCHAT_PORT` to 4002 explicitly. This recommendation comes from the operational notes of the Multi-Client Pattern (Two Modules, Two Ports) in the Zoom plugin for Claude.